**Q: Nobody here will grant me Project Owner. Which smaller Google Cloud roles should I request to set up an EFS bucket?**

For Enterprise Frontier Safeguards (EFS, in beta) customer-owned storage on Google Cloud Storage, the alternative to Project Owner is all four of these roles on the project:

- `roles/storage.admin`
- `roles/cloudkms.admin`
- `roles/iam.roleAdmin`
- `roles/serviceusage.serviceUsageAdmin`

A subset doesn't meet the requirement. Policy changes need a separate role, `roles/orgpolicy.policyAdmin`, granted on the Google Cloud organization rather than on the project. Project Owner doesn't include that role, so it's needed for policy changes whichever project-level option you get. Checking your Google Cloud organization policies is the first part of setup.